When a contract listed on Schedule 3.X, the Material Contracts schedule, creates a lien, that same contract should appear on the liens schedule too. The case illustrates a wider requirement that the contracts schedule agree with the other representations (reps) in the purchase agreement. Checking for that agreement before delivery is one item in the cross-check of `material-contract-schedule`, a skill in the corporate-legal plugin from the GitHub repository anthropics/claude-for-legal.